Flat-looking generated designs were, by one engineer's account, what earlier AI models produced: they had intelligence but were short on taste and character. The same engineer said the situation changed with Anthropic, and that now "we have both intelligent models and models with taste." The speaker works on Figma Make, the Figma product powered by Claude, and the opinion is quoted in Anthropic's case study on Figma.